Anthropic's Linked Billing Beta Terms, found at https://www.anthropic.com/legal/linked-billing-terms, set how a developer may use the Claude name and logo on the Linked billing button. This is the button that reads "Link your Claude organization" and links to the application's back-end route that starts the Linked billing approval. It belongs to Claude Platform OAuth, a beta that can change and might not be suitable for production use.